**One restriction and one addition for Claude Console automation**

Teams that automate the administration of a Claude Console organization had two items to check after January 7, 2027. Sensitive actions, such as inviting members, were blocked by default from that date for one kind of credential, the API key. On the same day, managing admins became possible in most Claude Console organizations, and the interface that received this ability was the Admin API.